**Review Session Changes in VS Code (Claude Code 2.1.348)**

Review Session Changes, part of Claude Code in VS Code, began covering more files in version 2.1.348. It now includes files that Claude changes with Bash commands while in auto mode or bypass permissions mode. The addition has one limit: it works in Git repositories only.